Grok Build is an AI coding platform listed on Claude Marketplace under the label "Powered by Claude". Its listing describes it as designed for teams and agents to build software together. The listing breaks that work into three stages: teams plan in shared projects, they scale with cloud agents, and they ship securely to production.